# What a mid-conversation change to `thinking.type` costs

A developer who watches a long Messages API conversation on Claude Sonnet 5.5 may want to stop the up-front reasoning once the hard questions are settled. Setting `thinking.type` to `"between_tools"` does that on this model. Turning off thinking saves time and tokens on short, routine tasks, but a change made inside a conversation has costs of its own.

The first is the cache. After `thinking.type` changes, messages that were cached miss the cache.

The second is history. Thinking blocks kept from earlier turns don't become free when thinking goes off. They are still billed as input.

The third is quality. Without thinking, Claude Sonnet 5.5 or any other model that allows the setting can leave out a tool call that the task needs, or write the call as ordinary text in place of a real tool call. Fixes for both problems are on the Turn off thinking troubleshooting page, along with fixes for errors about `"disabled"` and `"between_tools"`.

Two rules also restrict when the change is possible. One concerns timing: make the change between turns, never while a tool loop is in progress, that is, while Claude is still calling tools and receiving results. The other concerns effort. Several models, Claude Sonnet 5.5 among them, turn off thinking only at `high` effort or lower, and on those models effort can't change partway through a conversation. A conversation that began above `high` therefore can't drop its effort later to qualify. "Thinking types by model", on the Thinking configuration page, names the models with this limit.